Hoping to reuse existing code for locating test cases and comparing results, an open-source volunteer opens a helper folder in the Anthropic SDK for PHP and finds almost nothing in it. The folder is `util/`, within `fixtures/` of anthropics/anthropic-sdk-php, and nothing is missing from his checkout. It is a placeholder for an upcoming assertion-helper package.

The planned package covers case discovery, capture parsing, and the deep-subset assertions that the primary tests will use. Cases are the `<case>.txt` and `<case>.json` pairs under `ga/` and `beta/`, captures are the raw HTTP streaming responses in the `.txt` files, and the assertions check that the expected message is a deep subset of the accumulated one. The package's API is under design, and only a stub lives in `util/` for now.